A bakery owner has asked Claude what to post this month and now has a plan on the screen. She has run the shop for years and wants a say before anyone starts making graphics.

The content-strategy skill in Anthropic's Small Business plugin (GitHub repository anthropics/knowledge-work-plugins) includes that check. The skill analyzes sales data and produces a prioritized 30-day content brief. In Step 6, owner approval and iteration, Claude is told to present the brief to the owner and ask three questions:

- "Does this match your gut?"
- "Anything to adjust?"
- "Ready to feed this to social-content-engine for asset generation?"

The third question names `social-content-engine`, the plugin skill that turns the brief into a calendar and posts. The baker's approval comes before that handoff, so she can raise her objections while the work is still a plan.